**Owner and Claude Tag Admin: who does what**

The Owner role and the **Claude Tag Admin** permission overlap only partly in Claude Tag, the Claude app in Slack. Either an Owner or a Claude Tag admin can create access bundles and bind them to scopes. Three actions need an Owner: pairing workspaces, editing channel name patterns, and changing which channels Claude can search. The **Claude Tag Admin** permission is how an Owner on the Enterprise plan delegates many of the Claude Tag controls.